Every night, a background job at an online furniture shop asks Claude to write product descriptions and saves them to a database. The job is written in C# and already makes streamed requests, but nobody watches the text arrive. Its developer has an event loop that exists only to get to the end of the reply.

The Claude API C# SDK offers `Aggregate()` for this case, where only the final `Message` of a streamed request matters and no event needs handling. The SDK builds the message, with its content, tool inputs, stop reason and usage, so the loop can be deleted.

```csharp
var parameters = new MessageCreateParams
{
    Model = "claude-opus-5-6",
    MaxTokens = 64000,
    Messages = [new UserMessageParam { Content = "Describe an oak dining table" }]
};

Message message = await client.Messages.CreateStreaming(parameters).Aggregate();
```